A translation agency wants Claude (`claude-sonnet-5`) to cross-check terminology on several client websites at once. Its developer assumes the platform remembers which pages are open and slips private notes into the tab data for the model to read.

Neither assumption holds for the Claude API's browser use tool (`browser_toolset_20260801`), a toolset whose calls run entirely in the application's own browser automation. The application is the authority on which tabs exist. It picks every `tab_id`, the handle Claude uses to address a tab, and it reports the state in a `browser_state` content block:

```json
{
  "type": "browser_state",
  "tabs": [
    { "tab_id": "tab-1", "title": "Documentation", "url": "https://example.com/docs", "active": true }
  ]
}
```

Claude never receives this JSON directly. The API converts `tabs`, along with any download entries in `state_changes`, into text, and that text is what reaches the model.